A developer at a publishing house has registered the company's own encryption key with Anthropic and holds an ID that starts with `ekey_`. He wants the workspace used by the manuscript-editing tool to use that key, but his search for an attach method on the key resource turns up only `create` and `validate`.

The link is made from the workspace side. In Claude Platform's Admin API, attaching a customer-managed encryption key (CMEK) external key to a workspace is a workspace update. With the Python SDK, in releases from August 26, 2026 on, he passes the workspace ID and sets `external_key_id`:

```python
client.beta.organization.workspaces.update("<workspace-id>", external_key_id="ekey_...")
```

He replaces the first placeholder with the editing workspace's ID and the second with his key's ID. The `client.beta.organization.external_keys` accessor handles the key itself, while `client.beta.organization.workspaces` handles the attachment.